A real-estate research agent on Claude Fable 5 reads listing photos and long zoning files for minutes at a time. Users stare at a fake spinner, and the developer strips one-time instructions out of the conversation by hand.

Claude Fable 5.1 (`claude-fable-5-1`) adds features aimed at these workarounds. Setting `thinking.display: "updates"` gives progress updates. Turn-scoped `clear_at` system messages carry instructions limited by turn. Per-message `effort` lets effort be set for individual messages. Content provenance is also new.

Compared with Claude Fable 5, Claude Fable 5.1 is stronger at multistep research, vision, long-context retrieval, computer use, long-running agentic coding, and knowledge work with documents, spreadsheets and slides. The upgrade has three breaking API changes, including a 400 on forced `tool_choice`. For new work, `claude-fable-5-2` is preferred.